A travel server that wants the user's confirmation before booking replies to the tool call with a question. In Model Context Protocol (MCP) version 2026-07-28 the reply looks like this:

```json
{
  "resultType": "input_required",
  "inputRequests": {
    "bookingConfirmation": {
      "method": "elicitation/create",
      "params": {
        "mode": "form",
        "message": "Please confirm your Barcelona vacation booking: flights June 15-22, beachfront hotel, total $3,000.",
        "requestedSchema": {
          "type": "object",
          "properties": {
            "confirmBooking": { "type": "boolean" },
            "travelInsurance": { "type": "boolean", "default": false }
          },
          "required": ["confirmBooking"]
        }
      }
    }
  },
  "requestState": "opaque-string-from-the-server"
}
```

The `message` explains the purpose to the user, `requestedSchema` defines the fields the client builds its form from, and `requestState` is the value the client echoes on retry. With `"mode": "form"` on an `elicitation/create` request, this result is a form-mode elicitation request.